`claude_gdrive_integration_created` is a Claude Compliance API activity type, returned as a `ClaudeGdriveIntegrationCreated` object by `GET /v1/compliance/activities`. It records that a Google Drive integration was enabled for the organization. Its required string field `integration_id` holds the tagged ID of the Google Drive integration, which looks like "claude_sync_source_01HX...".

```
GET /v1/compliance/activities?activity_types[]=claude_gdrive_integration_created
```